Marisol has been asked to write up a robotics company whose shares are not publicly traded, and she wonders how to show what investors have paid for it so far. The initiating-coverage skill's report template, in the equity-research plugin of Anthropic's anthropics/financial-services GitHub repository, has a part marked for private companies, titled Fundraising & Valuation. It opens with a fundraising history table, one row per round from Seed through Series A, Series B and later rounds:

```
Round    Date      Amount    Valuation    Lead Investor(s)
Seed     [Date]    $XM       $XM          [Investor]
Series A [Date]    $XM       $XM          [Investor]
Series B [Date]    $XM       $XM          [Investor]
[etc.]
```

A valuation evolution chart follows and shows the valuation's progression over time. Marisol then fills in three current valuation metrics: the latest valuation, the implied valuation multiple, and a comparison to public peers.